A chess-training site's developer follows reasoning research through a single forum, and she suspects that papers and lab announcements are slipping past her. Old posts resurface there too, muddying what is actually new.

Field monitor, a Claude Managed Agents quickstart that writes a weekly brief on a topic, opens with a search step that names both where to look and what to keep. Its prompt lists arXiv, Hacker News, lobste.rs and high-signal blogs, spelled out as OpenAI, Anthropic, DeepMind and the well-known substacks. A post qualifies on two conditions: it matches the given topic, and it falls inside the lookback window, the span of recent days being covered. That window is 7 days by default. The spread of sources addresses her missed papers, and the window addresses the recycled posts.